Programming in C++, Swift and Elixir, designing printed circuit boards (PCB design) and go-to-market work for reaching buyers: these are the areas where Claude was put to use at a music tech company run from Estonia with zero employees. The list spans software, hardware and business tasks. It is the account given in the description of the Code with Claude session "I built an entire music tech company with Claude", which words it as "Claude across C++, Swift, Elixir, PCB design, go-to-market."